Last quarter, a telecom reseller carefully listed its employees' Google account IDs in the settings of its plan-comparison agent server. This quarter, it is moving access decisions to a permissions service that it wrote itself, and the team assumes that the old list still filters callers first.

The list stops having any effect. When your own authorization service replaces the built-in roles (`admin`, `developer`, `user`) of a self-hosted Claude Managed Agents server, the server doesn't read the issuer entry's `roles` list.

This matters with identity providers that other organizations share. Google, like GitHub Actions, has one `issuer_url` for all its customers, so an outsider can get a token for the reseller's audience. With built-in roles, only the `roles` entries keep such callers out. After the replacement, the reseller's authorization service must refuse outsiders itself.